**Q: Before I wire up tools: how many ways are there to configure a money-handling Claude agent with Anthropic's payments prompt block?**

There are three, because the "Payments, account numbers, and financial records" system prompt block tells Claude never to send a payment itself.

1. **It must never pay.** Give it a tool that requests or queues a payment for a person to release, and nothing that can move money.
2. **Its only payment tool waits for a person's approval.** The block tells Claude not to call that tool, so add a separate request or queue tool, or switch to case 3.
3. **It is meant to send payments.** Remove the sentences starting `Never initiate` and `Prepare the payment request`, and have a person approve each payment call.

The block enforces nothing, so any tool that moves money needs per-call human approval.